**Do prompt cache hits count against my Claude API input token limit?**

Under the default limits they don't. The input tokens per minute (ITPM) limit counts uncached input only. By field:

- `input_tokens`, the tokens after your last cache breakpoint: counted
- `cache_creation_input_tokens`, the tokens being written to the cache: counted
- `cache_read_input_tokens`, the tokens read from the cache: not counted

Writing content to the cache therefore uses ITPM, while reading it back later doesn't. As for timing, the Claude API estimates a request's ITPM usage when the request begins, then adjusts that estimate during the request to match the number of input tokens it really used.